**Timeline: three patches to Anthropic's test impact analysis service**

Anthropic's test impact analysis service picks which tests run on each code change, using results that a component called the listener records from every continuous integration (CI) run. Sachin Malhotra's September 2026 article traced three quick fixes that preceded a full redesign, each shorter-lived than the one before.

**October 2025: a bigger machine (lasted 70 days).** The service was showing strain, and the team was paged two days straight. The fix was to double the cores running the service. Malhotra noted that ownership was murky even with a clear trend line: no one wanted to own another piece of infrastructure, and the CI team had larger priorities.

**The following February: sharding (lasted 29 days).** Exponential growth in CI jobs strained the service again, and the team chose to parallelize. The insight was that ordering test results correctly required only a single writer per package, not one writer for everything. Claude generated the code that split each package's state into a shard with its own worker.

**March: daily restarts (lasted less than a day).** The process reached its memory limit by mid-afternoon on most weekdays. A search for quick fixes turned up only four bugs. Swapping the memory allocator, an attempt to optimize garbage collection, did nothing. The team did not want to risk memory profiling a singleton, meaning a single running instance, that was already under heavy load. Restarting it bought less than a day.